PR Steward is a beta agent in Claude Ship, Anthropic's product for automating GitHub pull requests. It works on review feedback, failing checks and merge conflicts in the cloud, so review doesn't wait for a developer to come back. PR Steward is designed to leave approving and merging to the team. Anthropic advises using branch protection to require the approvals a team wants before anything merges.